Connectors give Claude access to financial data providers. Once a firm's data platforms are connected, Claude conducts its research and analysis on current data, and the user does not have to gather figures by hand from multiple sources. To find tools from trusted financial partners, a user browses the connector library in Claude's settings. S&P Global and Daloopa are examples of connections used for financial modeling.